**Q: What is the Claude SMB Trainer Program, and why did Anthropic start it?**

It is an Anthropic initiative to bring Claude workshops to small and medium-sized business communities across the United States. Lina Ochman, Anthropic's Head of U.S. SMB, explained on September 10, 2026 that the Claude SMB Tour showed owners were excited by AI but lacked the resources and community to adopt it at scale, and that Anthropic can't meet the need alone. Anthropic said the program would kick off with two sessions, in San Francisco and New York City. These would give community and AI partner organizations tools to help others learn AI fluency best practices, inspired by Anthropic's SMB-focused course, along with hands-on learning.